**Steps needed to restart a session stopped by its spend cap**

Only one step is required when a Claude Managed Agents (beta) session sits idle with the stop reason `budget_reached`. Whatever the cap halted resumes automatically once the cap is moved above the consumed cost or taken away, and taking it away can't be undone. Workflow runs that an interrupt paused are not covered and keep waiting for a `user.message` asking the agent to continue its runs. The step itself is a session update to `budget`, which is `client.beta.sessions.update` in Python.